Priya maintains her own agent loop and would like a ready-made set of graded tasks to run through it, without adopting someone else's client code or installing a stack of dependencies.

The `desk_agent` package in the Claude Cookbooks, the eval behind the latency cookbook, suits this. It holds the tasks, the system prompt, the simulated tools and the graders for an auto claims assistant. Because it uses only the standard library and makes no API calls, any agent loop can drive it.

Inside, the `_gen/` folder holds the policy manual's text, the parts catalogue and each task type's grader. The package reads its data from `items.json` and `ledgers.json` in `data/final/`. One limit matters if Priya hopes to make new tasks: the generators and solvers that produced the existing ones don't ship with the package.